A condo-association newsletter tool marks a draft "finished" as soon as Claude's words stop arriving. The editor occasionally opens a finished draft that does not read like one, and the tool has kept no record of why the output ended.

Silence on the stream says nothing about the cause. Once a Messages API stream completes, the application should handle the response's `stop_reason` value, which reports why the response ended. It is `null` in the opening `message_start` event and is filled in by the `message_delta` event shortly before `message_stop`. The relevant part of that event looks like this:

```json
{"type":"message_delta","delta":{"stop_reason":"end_turn","stop_sequence":null}}
```

The newsletter tool should read `stop_reason` after every completed stream, store it with the draft, and give each value its own handling before deciding on the draft's status.